**Get Skill on Google Cloud (Anthropic managed)**

On Google Cloud (Anthropic managed), the beta Get Skill endpoint retrieves one skill through `claude.googleapis.com`. The URL path contains the project, the location `global` and the workspace ID, followed by `/invoke/v1/skills/` and the skill ID:

```bash
curl https://claude.googleapis.com/v1/projects/$ANTHROPIC_GOOGLE_CLOUD_PROJECT/locations/global/workspaces/$ANTHROPIC_GOOGLE_CLOUD_WORKSPACE_ID/invoke/v1/skills/$SKILL_ID \
    -H 'anthropic-version: 2026-10-21' \
    -H "Authorization: Bearer $(gcloud auth application-default print-access-token)"
```

The bearer token is the access token printed by `gcloud auth application-default print-access-token`.